Between installing the plugin and making a first website request, there is one setup step for users of Flint's AI website builder: authentication. It is done by running `/mcp` and then choosing the "Authenticate" option for Flint. This is the first post-installation instruction given for the Flint plugin in the Claude plugin marketplace, which reaches Flint's platform over MCP (the Model Context Protocol).